**Two audiences for Prophecy DataGPT, compared**

Prophecy addresses its Claude plugin, Prophecy DataGPT, to two groups: business teams on one side, and data teams and IT on the other. Every claim below is Prophecy's own.

| | Business teams | Data teams and IT |
|---|---|---|
| Main activity | Go from raw data to a trusted report in plain language, using the team's definitions | Review and approve AI-built workflows instead of rebuilding them |
| Role of code | Each answer includes its workflow and code, so any number can be checked | Workflows are backed by open code in Git |
| Handling of data | Messy, multi-tab Excel workbooks become clean tables on the data platform | Business-built work stays traceable to source, separated by team, with access by invite or domain |
| What approval leads to | Approved workflows rerun on new data the same way every time, or on a schedule | A knowledge graph grown from the company's catalogs learns from every approved workflow |

The two columns meet at the approved workflow. Prophecy gives data teams the part of reviewing and approving what the AI has built, and gives business teams the ability to rerun or schedule approved workflows. The same approved workflows are what the knowledge graph learns from.

Code appears on both sides as well, with different uses. A business user gets the code behind an answer as a way to check a figure, while data teams and IT get open code in Git standing behind the workflows that they review.